Bike-shop customers receive a plain-language explanation of each repair, written by Claude from the mechanic's notes. The feature is brand new, no single wording is correct, and the owner asks the developer for a quality number on each explanation.

A model-graded pointwise rubric supplies that. It is a second Claude call that reads three things (the input, a single output and a rubric) and returns a score with a short explanation. Here the input is the mechanic's notes, and the rubric lists criteria such as "names every part that was replaced".

This method fits when there is no baseline to compare against, or when an absolute per-case number is wanted instead of a win rate from comparing two outputs. It suits open-ended outputs like summaries, explanations and drafted emails, which have no single correct answer but do have clear quality criteria.